An `anthropic_service_account` with `create_before_destroy` needs a new `name` when the Anthropic Terraform provider goes through a forced replacement of it. Terraform creates the replacement while the old account is still unarchived, and two service accounts that aren't archived can't share a name, so reusing the name makes creation fail. Change the value in the same apply that replaces the old account:

```hcl
name = "release-bot-2"
```

The resource also has `deletion_protection`, which must be off before a replacement can succeed.